**Miggo (Claude marketplace listing)**

Miggo is listed in the Claude marketplace at claude.com/marketplace/plugins/miggo. It is an MCP (Model Context Protocol) server for Miggo's public API, and it connects Claude to the user's own Miggo security environment. Once connected, Claude can query six kinds of data held there: services, endpoints, vulnerabilities, findings, dependencies and third-party integrations. The listing page carries an "Add to Claude" link.